A fleet question phrased in everyday words can be put to the Samsara Assistant, and the reply comes back as a written answer. Plain language is all that the user supplies for the question. This option is available to people who have connected Claude to their Samsara account, and it appears among the capabilities listed for the Samsara MCP plugin in the Claude marketplace.